**An access token turned up in a shared log**

An engineer notices a customer's access token printed in a log that outsiders could read. The customer's Linked billing connection (Claude Platform OAuth, beta) is active and has no refresh token. Ordinarily you would keep such a connection linked and obtain a replacement access token by having the customer approve once more with the same `scope`. Exposure changes the order, because approving a second time leaves the exposed token unrevoked. Unlink the customer first, and only then request the approval.